Which hostname goes on the certificate? A developer hosting a genealogy site's record-transcription agent on Kubernetes has guessed at his own domain name.

In self-hosted Claude Managed Agents, the dispatcher (the component that gives each session a sandbox pod) serves a certificate that the sandboxes trust, and it carries in-cluster names. With the namespace `cma` created, he runs:

```bash
(umask 077 && openssl req -x509 -newkey ec -pkeyopt ec_paramgen_curve:P-384 -pkeyopt ec_param_enc:named_curve -nodes -days 825 \
  -subj "/CN=cma-dispatcher.cma.svc" \
  -addext "subjectAltName=DNS:cma-dispatcher.cma.svc,DNS:cma-dispatcher.cma.svc.cluster.local" \
  -keyout tls.key -out tls.crt)
kubectl -n cma create secret tls cma-dispatcher-tls --cert=tls.crt --key=tls.key --dry-run=client -o yaml | kubectl apply -f - &&
kubectl -n cma create configmap cma-dispatcher-ca --from-file=ca.crt=tls.crt --dry-run=client -o yaml | kubectl apply -f - && rm -f tls.key
```

The result is a P-384 certificate issued for 825 days. It lands in `cma` twice: in the TLS Secret `cma-dispatcher-tls` with its key, and in the ConfigMap `cma-dispatcher-ca` as `ca.crt`. The final command removes the local `tls.key`.